The maintainer of a property-viewing scheduler has a working `while` loop around the Claude API and wonders whether switching to the SDK's automation is worth it.

A calendar agent written both ways in Python on `claude-opus-5-6` offers a comparison. It has two tools, `create_calendar_event` and `list_calendar_events`, and is asked to check March 30, 2026 and add a conflict-free one-hour planning session. One version loops by hand over tool requests. The other uses the tool runner, the beta helper `client.beta.messages.tool_runner()`, with functions decorated by `@beta_tool`.

The expected output is identical: both note a 2pm to 3pm meeting and schedule the session for 10am to 11am. The gains are in the code. The runner version is about half as long, contains no manual loop, and keeps each tool's schema beside its implementation, since the schema comes from the function signature.